**Decision guide: does the Chameleon Control plugin for Claude fit your task?**

Chameleon Control is a Claude marketplace plugin for asking about what you manage in Chameleon Admin. Work through these four questions to see whether it matches what you want to do.

*Are you a Chameleon customer in the European Union?* The plugin's listing names that group as its audience. If you fall outside it, you are not among the customers it is described as serving.

*Do you want answers, or do you want to make changes?* Chameleon Control is read-only. Asking Claude about the buildings, apartments and controllers you manage is within its scope. Altering them is not.

*What is your question about?* The plugin includes a skill called `control`, which covers how to answer questions using the plugin's Chameleon Control connector. Its description names six subjects: Chameleon projects, buildings, apartments, controllers, heating zones and meters. A question about a heating zone or a meter therefore falls within the subjects the skill addresses. The same skill also covers how to connect the connector, so it is relevant at setup as well as afterward.

*Do you want a report rather than an answer to a single question?* The plugin's `/project-health` command produces a weekly health report. Each report is for one Chameleon project, so the unit of the report is the project and not an individual apartment or controller.